# Troubleshooting Claude fast mode: errors and unexpected speeds

These entries cover Claude Messages API requests that set `speed: "fast"` to use fast mode, the faster inference configuration for supported models.

**Every fast request to a model returns an error.**
Check whether the model supports fast mode on your platform. Unsupported models answer with an error. A supported one, such as Claude Opus 5.5 on the Claude API, returns `usage.speed` equal to `"fast"` when it runs at fast speed.

**Claude Opus 4.6 succeeds but is no faster.**
Fast mode does not exist for Claude Opus 4.6. With the `fast-mode-2026-02-01` beta header attached, the request is accepted and processed at standard speed, and `usage.speed` shows `"standard"`.

**The same Claude Opus 4.6 request returns `400` elsewhere.**
That is expected on Claude Models on Google Cloud (Anthropic managed), which rejects the request even when the beta header is present.

**Requests intermittently return `429` or `529`.**
You have exceeded fast mode's rate limits, ramp limits or capacity. Ramp limits can produce a `429` after a sharp rise in fast mode usage, even when you are under your rate limit.

**A call pauses briefly, then succeeds.**
One possible cause is an automatic retry. By default, the Anthropic SDKs retry fast mode `429` errors up to two times and wait out the `retry-after` delay first. For rate limits the wait tends to be brief, because tokens are replenished continuously and requests go through once capacity returns.

**Fast mode cannot be combined with batches or Priority Tier.**
Neither combination is offered. Fast mode is unavailable with the Batch API and unavailable with a Priority Tier commitment.